A language-learning startup scripts its setup and prefers not to click through a console. Its lesson generator runs on AKS with Entra Workload Identity. The Entra tenant is already registered with Anthropic as a federation issuer, a service account exists, and the developer needs the definition linking the pod's identity to that account.

That definition is a Workload Identity Federation rule, which can be sent to the Admin API. For v2.0 Entra tokens:

```json
{
  "name": "azure-inference-worker",
  "issuer_id": "fdis_...",
  "match": {
    "audience": "<APP_ID>",
    "claims": {
      "oid": "<object ID>",
      "tid": "<TENANT_ID>"
    }
  },
  "target": {
    "type": "service_account",
    "service_account_id": "svac_..."
  },
  "workspace_id": "wrkspc_...",
  "oauth_scope": "workspace:developer",
  "token_lifetime_seconds": 600
}
```

`<APP_ID>` is the client ID of the app registration representing the Claude API audience, `oid` is the managed identity's object ID, and `tid` is the tenant ID. The `600` seconds applies to the Anthropic access token that the exchange returns.